**Seeing how billed output tokens were spent**

Part of the output billed on a call to the Claude API's beta Messages endpoint can be internal reasoning that may have reached you in summarized form. For billing, the figure to trust is `usage.output_tokens`, the inclusive and authoritative total. To understand what that total consists of, consult the read-only breakdown by category in `usage.output_tokens_details`, which exists for observability and can be null.